**PopHIVE's data comes from a commercial analytics vendor, right?**

No. The Claude marketplace listing for the PopHIVE Public Health Data plugin attributes the data to an academic institution: it says the plugin "provides comprehensive access to PopHIVE's public health datasets from Yale School of Public Health." The word "comprehensive" is the listing's own description of that access. Some of the underlying feeds do originate with other organizations, since the listing also names CDC systems, Epic Cosmos and Google Health Trends among the data that the plugin includes, but the PopHIVE datasets themselves are credited to Yale School of Public Health.